The Claude Enterprise analytics dashboard shows usage and cost by group and by user. It places output next to what that output cost, so an admin sees both in the same view. Anthropic's examples of the output shown are artifacts created, files edited, and skills and connectors used. This view is one of the analytics and cost controls that Anthropic announced for Claude Enterprise admins.